A final line reading `Successfully installed ... tau2-1.0.0` means the install worked, even when a red `ERROR: pip's dependency resolver...` block about unrelated packages appears above it. Reaching that line takes five steps: `git clone https://github.com/sierra-research/tau2-bench`, `cd tau2-bench`, `python3 -m venv .venv`, `source .venv/bin/activate` and `pip install -e .`. The new virtualenv keeps pinned dependencies from clashing with packages in the global Python. This is how the Picking the Right Model workshop guide in anthropics/cwc-workshops installs tau2-bench with pip.